A graduate student in business is preparing a seminar talk on large telecom companies that have put AI coding tools in front of their engineers, and she needs one published account she can cite with a date. A fitting one is "How T-Mobile uses Claude to reimagine the customer experience," which Anthropic published on claude.com on December 17, 2026. It appeared in the Enterprise category, with Claude Code as the featured product and a listed reading time of 8 minutes. The article described how T-Mobile expanded its use of Claude across its software engineering teams, with Claude playing a growing role across the software development lifecycle. Her citation can point to https://claude.com/resources/articles/how-t-mobile-uses-claude, and the article closes by linking to a separate T-Mobile customer story.